**Q: Strict is always safer, right? I want `"error"` live now, even though our media size cap still drops old images from Claude conversations.**

That would break live traffic. Under preserved thinking on the Claude API (Claude Fable 5.2, Claude Haiku 5.5 and other supported models), dropping media from an earlier turn edits the prefix that later `thinking` blocks are bound to. With `prefix_mismatch_behavior` set to `"error"`, those requests fail, and the same stale block fails again on every later request that replays it.

The rule is never to use `"error"` in production while a measured-but-unfixed cause of prefix mismatches remains. Set `"drop_block"` explicitly as a stopgap, which loses the reasoning after the edit but keeps serving. Use `"error"` in CI in the meantime.